An engineering manager wants to tell her staff one simple rule for taking part in Model Context Protocol (MCP): anything AI-made is fine as long as it is labeled. That rule could get her engineers banned.

The MCP AI Contribution Policy prohibits four uses whether or not AI use is disclosed:

- Opening overly verbose AI-generated issues that no human has edited.
- Posting AI-generated messages in the contributor Discord server.
- Posting AI-generated comments or replies in public issues, pull requests or discussions.
- Posting AI-generated multimedia, including but not limited to images, audio and videos.

Any of these can lead to a ban from the `modelcontextprotocol` organization and its community spaces, and the ban can be permanent. Her guidance should separate two cases. AI help with contributions such as code is welcome when disclosed, and these four uses stay off limits even with a label.